**`RS256` in the MCP authorization examples**

`RS256` is the token signing algorithm that the Model Context Protocol (MCP) authorization example servers (protocol version 2026-07-28) accept for JWT access tokens. The C# example calls it `RsaSha256`. Replace it if your authorization server signs with a different algorithm. One condition applies to Python: after such a change, the keys that the authorization server publishes must have an `alg` value. The Python example sets the algorithm in its PyJWT call:

```python
claims = jwt.decode(
    token,
    signing_key,
    algorithms=["RS256"],
    issuer=ISSUER,
    audience=MCP_SERVER_URL,
    leeway=30,
    options={"require": ["exp"]},
)
```